An interactive-fiction studio runs a Claude API narrator whose adventures last hundreds of turns. With every move the player makes, the app uploads the whole story so far, and the upload keeps growing.

Message threads are the latency lever for a long, growing conversation that is uploaded again on every call. They are used on top of prompt caching, so the studio keeps its caching and adds threads to it.

Three checks come before adopting them. Message threads don't suit one-call tasks, so the studio's character-name generator stays as it is. They don't suit code that rewrites history, which matters if an undo button edits earlier turns. Nor do they suit a workload that needs context editing or compaction. If the longest adventures depend on either of those, the narrator is a poor candidate for message threads.